**Q: Halfway through handling a request, my MCP server realizes it needs more information from the client. Do I just send `elicitation/create`?**

On Model Context Protocol (MCP) specification revision 2026-07-28, the server doesn't initiate that request. The revision introduced the Multi Round-Trip Requests (MRTR) pattern (SEP-2322), which replaced server-initiated requests such as `roots/list`, `sampling/createMessage` and `elicitation/create`. The exchange has two steps:

1. Your server answers with an `InputRequiredResult`, marked `resultType: "input_required"`. Its `inputRequests` field carries the requests for the extra information needed to process the request.
2. The client retries the original request and supplies that information in `inputResponses`.

The missing details therefore reach your server on the retry of the same original request.